A translation agency's tool has one agent that localizes product manuals and no helper agents at all. The developer wants it to get guidance from a second model on hard terminology, and assumes that this means building a list of helpers and adding the second model to it.

In Claude Managed Agents (beta), no such list is needed. The advisor, a model that the session's primary thread can consult mid-turn, works with or without a roster (the set of subagents that a coordinator delegates to). It is its own member of the `multiagent` block, and it never appears as an entry in `subagents.predefined_agents` or `workflows.predefined_agents`.

The member has exactly two fields, `type` and `model`:

```python
"advisor": {"type": "enabled", "model": "claude-opus-5-6"}
```

If the agency later adds a roster of per-language workers, the `advisor` member stays where it is, with the same two fields.